A developer at a supermarket group is rotating the credential behind a tool that reviews Claude activity across all subsidiaries. The old key has the `read:org_audit` scope. The parent organization is enrolled in Centralized Management, which allows Admin API keys that work across every organization under it when it includes a Claude Enterprise organization, and he needs to specify the new key's scopes.

For a replacement key under Centralized Management, four scopes are selected in place of `read:org_audit`:

* `read:compliance_activities`
* `read:compliance_user_data`
* `read:compliance_org_data`
* `read:rbac_groups`

His tool also shows who belongs to each subsidiary. To read members, invites or custom roles, he additionally needs a `read:members` key created in each organization.

The cross-organization key is made at https://admin.claude.com/api-keys under **Identity and access**. Since it carries Compliance API scopes, the parent organization owner has to create it.